The grant-rfp-writer skill in Anthropic's Small Business plugin holds that a gap the owner fills in five minutes beats an invented figure. Its drafting reference reasons that a made-up number can survive "into three future proposals" because it was already written down and looked authoritative. Missing facts are flagged with gap markers such as `[NEEDS RAY]`, and those are temporary. The rule is "Never let a placeholder ship." The skill's pre-submission check greps for every marker and blocks on any that remain.